The owner of a commercial cleaning business is tidying his sales pipeline and asks why one extra record for the same job should matter. Wouldn't it be quicker for Claude to open a fresh one whenever it can't find the right place for a call note?

The gotchas reference of the `crm-autopilot` skill, from Anthropic's small-business plugin, explains the cost. Duplicate deals, it says, are very hard to untangle in HubSpot. They split activity history between two records, they confuse reporting, and the owner usually notices only weeks later, when a forecast looks wrong. In the reference's bad example, the skill creates "Acme — new opportunity" to hold a call, leaving two Acme deals and an owner with no idea which is real. The skill therefore tells Claude to ask which deal to use and never to create one for the owner.